In a fact-checking plugin for a newsroom, the follow-up request after an interrupted answer is built by a helper that sends only the message history. It sometimes comes back with a validation error.

The helper is dropping the tools. On the Claude API, a long turn that uses server tools (tools Anthropic runs, such as web search) might pause with `stop_reason: "pause_turn"`. The paused content can end with a `server_tool_use` block whose tool has not run yet. If that tool is missing from the continuation request, the API returns a validation error.

The fix is to include the same tools in the continuation as in the original request. With the Python SDK, where `messages` holds the user message and the paused response:

```python
continuation = client.messages.create(
    model="claude-opus-5-6",
    max_tokens=4096,
    messages=messages,
    tools=[{"type": "web_search_20250305", "name": "web_search", "max_uses": 10}],
)
```